"How does it know where our catalog file is, and what it's comparing against?" A developer who just joined a tooling team asks this after reading a workflow that sets nothing but an API key.

The answer lies in two defaults of the `scan-plugins` action from anthropics/claude-plugins-community. The `marketplace-path` input locates the marketplace file and defaults to `.claude-plugin/marketplace.json`. The `base-ref` input is the point of comparison, and it defaults to the PR base, the push `before` commit, or `origin/main`.

The two matter together because the action picks its targets as the external entries that changed versus `base-ref`. A repository that keeps its marketplace at `.claude-plugin/marketplace.json` and is content with the default comparison needs neither input. If the file lives elsewhere, the developer sets `marketplace-path`, and to compare against a different ref he sets `base-ref`.